**Can I keep one shared list of event names for both the Managed Agents session stream and webhooks, and route everything by the part before the dot?**

Keep two lists. In Claude Managed Agents (beta), webhook event types are separate from the session stream's event types, and some names differ. The idle state shows the mismatch:

| Channel | Event name |
| --- | --- |
| Session event stream | `session.status_idle` |
| Webhook | `session.status_idled` |

Routing by prefix works for persisted event types, because they follow a `{domain}.{action}` convention: `user.message` has the domain `user` and the action `message`, and `session.status_idle` has the domain `session`. Event deltas, which exist only on the stream, are the exception to that convention, so your router has to handle them separately.